The `refresh` block of an `mcp_oauth` vault credential in Claude Managed Agents (beta) is what enables auto-refresh of the OAuth access token for an MCP server. Its `token_endpoint` field is the URL where Anthropic posts the `refresh_token` grant. If you have only an access token with no refresh capability, omit `refresh` entirely. The credential then works until the token expires, after which the agent loses access.